During code review at a car-rental company, one engineer suggests adding a browser-access header to the server process that has Claude classify customer emails, "just in case". He saw a colleague's web demo get refused and worries that the server will be next.

The Claude API has two rules for browser traffic. A cross-origin (CORS) request needs the `anthropic-dangerous-direct-browser-access: true` header, and some organization and workspace settings, including legacy zero data retention (Legacy ZDR) and HIPAA readiness, block browser requests even with it. Both rules apply only to requests that include an `Origin` header.

Browsers add `Origin`. Server-side HTTP clients normally don't, so an email classifier that builds its own requests without `Origin` falls outside both rules. The case to watch is a back end that forwards a browser's request unchanged, since that request keeps its `Origin` header.